**Enterprise Frontier Safeguards** is an option to select during **Create workspace**, which starts from the Workspaces page in the Claude Console. A company offering EFS on Claude Platform picks it for the workspace that will handle customer traffic, then chooses its own bucket for each of the two storage settings and, if it uses one, its key. The step is unnecessary when all of the company's customers hold their own key and bucket.